**Lab exercise: install `ant` and obtain a Claude API token**

*Goal.* Finish with an access token on your own computer, obtained without creating an API key. `ant` is the command-line tool that handles Claude API sign-in.

*Part 1: install.* Pick the one route that matches your machine.

macOS, Linux, or WSL, with the install script:

```bash
curl -fsSL https://platform.claude.com/install/ant.sh | sh
```

macOS, with Homebrew:

```bash
brew install anthropics/tap/ant
```

From source, which requires Go 1.26.11 or later:

```bash
go install github.com/anthropics/anthropic-cli/v2/cmd/ant@latest
```

On Windows, open Windows Subsystem for Linux (WSL) and run the curl command there.

*Part 2: sign in.*

```bash
ant auth login
```

A browser opens. On a first sign-in you select a workspace. Anyone who belongs to more than one organization selects the organization before that.

*Check your understanding.*

1. Where is the token now? The CLI stored it on this computer.
2. What does it cover? The single workspace you selected.
3. Whose identity do its calls carry? Yours.
4. Your lab partner saw no organization prompt. Why? That choice appears only for people in more than one organization.
5. You signed in inside WSL. Where should your program run? Inside WSL as well, so that it finds the sign-in.
6. You picked the wrong workspace, or your machine has no browser. Are you stuck? No. The CLI has authentication options for switching workspaces or organizations and for signing in on a computer with no browser.